**`inputSchema` generated from Python type hints**

The `inputSchema` is the part of an MCP tool definition that lists a tool's inputs for Claude, and the MCP Python SDK generates it from the function's inputs and type hints. An input written `day: date` turns into a string with the format `date`. One written `hour: int` turns into an integer. For `people: int = 1`, the result is an integer that carries its default of 1.

```json
"inputSchema": {
  "properties": {
    "day": {"format": "date", "type": "string"},
    "hour": {"type": "integer"},
    "people": {"default": 1, "type": "integer"}
  }
}
```